On a slow afternoon, the developer behind a bakery chain's cake-ordering chat decides to see how Claude would handle custom requests. He would rather edit configuration than rewrite calls built on OpenAI's official library.

The OpenAI SDK compatibility layer for the Claude API makes that possible, provided the client is an official OpenAI SDK. He sets the base URL to `https://api.anthropic.com/v1/`, replaces the OpenAI key with a Developer API key from the Claude Console, and changes the model name to a Claude model such as `claude-opus-5-6`.

The type of key decides whether a fourth step applies. A personal or service account key that is scoped to the organization must be accompanied by the `anthropic-workspace-id` header on every request. Setting it as a default header on the client covers all calls. The layer is meant mainly for testing, not for most production use.